**Q: I'm writing a parser for the Claude Tag Bundle plugins endpoints. Do the read and the update return different shapes, and is every listed plugin live?**

One parser handles both. Reading or updating the plugins of a Bundle, which gives Claude tools in Slack, returns a JSON object with `type`, `bundle_id`, and a `plugin_ids` array:

```json
{
  "type": "bundle_plugins",
  "bundle_id": "capp_011CZkZjLP1cWxj5EtMmdgbq",
  "plugin_ids": ["plugin_01Hq3vX8kZcN2mB7pR4tY9wL"]
}
```

After an update, `plugin_ids` holds the new list. Being listed doesn't prove that a plugin is live, though: the array can include plugins that don't load, such as deleted ones. These endpoints belong to the Claude Tag API, which is in beta and available only to Claude Enterprise organizations.